**Q: Paths between `ant apply` files: relative to the repo root or to something else?**

They are relative to the file that contains the reference. That is why Claude Managed Agents files in sibling folders start their links with `../`:

```yaml
# frontmatter of agents/summarizer.md
skills: [../skills/pr-summary]
```

```yaml
# frontmatter of deployments/nightly.md
agent: ../agents/summarizer.md
environment_id: ../environments/cloud.yaml
```

Anthropic's `ant apply` turns each path into the resource's ID. For a resource that your files don't manage, write the ID itself, such as `agent_01...` or `env_01...`. Any other value is sent as written. A deployment's `vault_ids` field is the exception to path references and takes only `vlt_...` IDs.